`initial_events` is a list in the `Weekly field digest` deployment of the Field monitor quickstart for Claude Managed Agents, and it starts each run. It contains one event of `type: user.message`. The event's `content` is itself a list, holding one block of `type: text` with the weekly request.

```yaml
initial_events:
  - type: user.message
    content:
      - type: text
        text: |-
          Run your scan for the past 7 days and write this week's digest.
```